Going from a Glean search hit to a `/getdocuments` call requires the index-wide ID stored at `.document.id`. The same nested object says which app the item came from (`datasource`) and what type it has within that app (`docType`), and it carries a `title` and `url`. Authorship and timing sit one level deeper in `metadata`, which includes `author`, `createTime`, `updateTime`, `documentId` and `datasource`.

```bash
jq '[.results[].document | {id, docType, author: .metadata.author}]'
```

In the API reference for the enterprise-search skill (anthropics/claude-tag-plugins), this object type is called Document.